Rereading the response from a refused Google Cloud token exchange will not reveal what went wrong. In Workload Identity Federation for the Claude API, that response is opaque: status `401`, error `authentication_error`, message `Authentication failed`. To learn why the Google identity token was denied, open the Claude Console and check the deny reason on the authentication history page, located at `https://platform.claude.com/keys/workload-identity?tab=history`.